To restart a grant-writing assistant quickly, a nonprofit's developer wrote a script that hard-kills the agent process and launches a fresh one. Staff soon report that the agent forgets details it recorded minutes before each restart.

The script skips a step that Claude Managed Agents (beta) relies on. A self-hosted worker, the process running sessions on your own machine, performs a teardown when it is canceled, but a killed process performs none. Memory edits that had not yet synced to the memory store are lost.

A clean stop takes two steps. First, ensure that both SIGTERM and SIGINT cancel the worker. Second, send SIGTERM and wait before any hard kill. During that wait the worker ends whatever tool call is in flight and uploads changed files to the memory store.